In the brand-voice-enforcement skill, part of Tribe AI's Brand Voice plugin for Claude Cowork, tone is the element that changes with content type and audience. Claude sets it using the tone-by-context matrix found in the user's brand guidelines. Three dimensions are set this way: formality, or how formal or casual the piece should be; energy, or how much urgency or enthusiasm it carries; and technical depth, or how detailed or accessible it is.